The `permissions` setting in Claude Code holds the allow, ask, and deny rules together with the default permission mode. `permissions.allow` approves the listed tool uses without a prompt. `permissions.ask` prompts before the listed tool uses, and `permissions.deny` blocks them. `permissions.defaultMode` sets the default permission mode for new sessions. Each of these keys is valid in any settings file: user (`~/.claude/settings.json`), project (`.claude/settings.json`), local (`.claude/settings.local.json`), or the managed settings that an organization deploys.